**`compaction_limit_reached_error` and `tool_use_limit_reached_error`**

`compaction_limit_reached_error` is the error for the compaction limit in Claude Managed Agents (beta), and `tool_use_limit_reached_error` is its counterpart for the tool use limit. Both limits are stops. In a session with async tools, they have the same effects on the primary thread:

| Stop | New calls from scripts | Your next message |
| --- | --- | --- |
| Compaction limit | Can run | Leaves scripts open |
| Tool use limit | Can run | Leaves scripts open |